The Outlook (Graph) use case of the Claude Office add-in requires five delegated Microsoft Graph permissions on the customer's own Entra app. An admin adds them through API permissions → Microsoft Graph → Delegated:

```
Mail.ReadWrite
Calendars.Read
People.Read
User.Read
offline_access
```

This list comes from the app registration steps in the claude-for-msft-365-install plugin, part of the anthropics/financial-services repository on GitHub.